**How to fill in the last four parts of a BUILD_PLAN.md**

These steps follow prompts/BUILD_PLAN_TEMPLATE.md in anthropics/riv2025-long-horizon-coding-agent-demo, an archived, unmaintained repository built for the AWS re:Invent 2025 demo. The template describes the project specification that the demo's coding agent works from, and it ends with these elements:

```xml
<success_criteria></success_criteria>
<build_output></build_output>
<key_implementation_notes></key_implementation_notes>
<sample_data></sample_data>
```

1. **Define "done" in `<success_criteria>`.** Cover five dimensions. Under functionality, list which features must work. Under user experience, address responsiveness, transitions and feedback. Technical quality means TypeScript strict mode, no console errors and passing tests. Visual design means adherence to the aesthetic guidelines. The build should be clean, with no warnings.

2. **Describe the build in the top-level `<build_output>`.** Give the command, such as "npm run build", the output directory, such as "dist/", and the expected contents: index.html, JS bundles and assets. The deploy-preview.yml workflow looks for dist/ in workspace subdirectories, so if your directory is a different one, note that here.

3. **Record decisions and constraints in `<key_implementation_notes>`.** Include the critical implementation paths the agent should follow, which layers to build first, the monorepo structure and build dependencies, and performance considerations. State the testing strategy too: unit, integration and e2e (end-to-end) tests, and which tools to use.

4. **Supply seed data in `<sample_data>`.** This is the template's final element. Write realistic sample values for each entity type. The agent seeds them into the application, which helps with testing and makes demos look realistic.